**Example 200 response of Retrieve a Credential (Claude API, beta)**

Retrieve a Credential fetches one credential from a vault. Anthropic's example 200 response has nine top-level fields: `id`, `archived_at`, `auth`, `created_at`, `metadata`, `type`, `updated_at`, `vault_id` and `display_name`. In this example, `archived_at` is null.

```json
{
  "id": "vcrd_011CZkZEMt8gZan2iYPQfSkw",
  "archived_at": null,
  "auth": {
    "mcp_server_url": "https://example-server.modelcontextprotocol.io/sse",
    "type": "static_bearer"
  },
  "created_at": "2026-03-15T10:00:00Z",
  "metadata": {
    "environment": "production"
  },
  "type": "vault_credential",
  "updated_at": "2026-03-15T10:00:00Z",
  "vault_id": "vlt_011CZkZDLs7fYzm1hXNPeRjv",
  "display_name": "Example credential"
}
```